**Q: I'm new to the Clinical Trial Protocol skill from anthropics/healthcare. When it starts researching, how does it know what my product is and who it's for?**

It reads a metadata file. The first action in the skill's research step is to load `waypoints/intervention_metadata.json`. From that file Claude is told to take the intervention name, its type (device, drug or biologics), a description, the indication, the target population, the initial context and any discovery clarifications. The type matters for what comes next, because the Clinical Trial Protocol skill runs its device-specific regulatory research only when the type is "device".